**Tutorial: appending blocks to a message with the Anthropic TypeScript SDK v1**

Suppose an editor lets people attach a screenshot to a message in a saved conversation. With `@anthropic-ai/sdk` 1.0.0, the release built for Claude API version `2026-10-21`, the helper that swaps in new content stops compiling.

**Start with the type.** `MessageParam` used to be one interface. It is now `UserMessageParam | AssistantMessageParam | SystemMessageParam`, and `BetaMessageParam` is the union of `BetaUserMessageParam`, `BetaAssistantMessageParam` and `BetaSystemMessageParam`. Only types changed, and the SDK sends the same fields and values.

**Confirm what still works.** A literal that states its role passes as before:

```typescript
const first: Anthropic.MessageParam = { role: "user", content: "Hello, Claude" };
```

Python SDK v2 treats `{"role": "user", "content": "Hello"}` the same way.

**Find the cause.** The old helper ignored the role:

```typescript
const copy: Anthropic.MessageParam = { ...message, content: blocks };
```

Here `message` might be a system message, whose `content` allows only a string or text blocks (in `beta`, also `tool_addition` and `tool_removal` blocks). An image block in that position is a compile error.

**Narrow, then replace.**

```typescript
const copy: Anthropic.MessageParam =
  message.role === "system" ? message : { ...message, content: blocks };
```

**Apply the same habit in `beta`.** Only the beta system type has `clear_at` and `output_config`, so test `role` before reading either. Its `content` is optional, which means the `content` of a `BetaMessageParam` may be `undefined`.